**Q: What keeps auto-resume from going on forever? And what happens when it gives up?**

You set the limits. `betaAutoResumeMiddleware` in the Anthropic TypeScript SDK, the beta middleware that resumes turns cut short by `max_tokens`, the server timeout or `pause_turn`, accepts `maxResumes`, `shouldResume` or both:

```ts
const client = new Anthropic({ middleware: [betaAutoResumeMiddleware({ maxResumes: 3 })] });
```

Once a limit is reached, you get the turn back as it is.

The limits carry into the SDK's other helpers too. A message thread made with `client.beta.messages.thread(...)` resumes its turns within those same limits. A tool runner, the helper that automatically invokes your tools, stops at any turn that reaches them.